After a long back-and-forth with Claude about cities, trains and which days to spend where, a retired teacher has a trip taking shape, scattered across the conversation. She would like it turned into something she can act on, step by step.

The Trello connector on Claude, listed in the Claude marketplace, covers this use. Its listing says it can "Capture and organize new ideas into an actionable plan". The connector works through the Trello MCP server, which lets Claude interact with Trello boards, cards and tasks in natural language, so the plan already discussed can become a board. With the connector configured, she types a request like the listing's example: "Create a Trello board for the Italy travel plan we just discussed." The request points back to the conversation, which spares her from retyping the ideas in Trello.